The `authorization_token` field of a `github_repository` resource in Claude Managed Agents authenticates git access to the mounted repository. It is a GitHub Personal Access Token, and it does not serve as authentication for the GitHub MCP server. That server uses an OAuth credential stored in a vault, whose ID goes in the session's `vault_ids` list. The Python SDK call shows both:

```python
import os

session = client.beta.sessions.create(
    agent=agent.id,
    environment_id=env_id,
    vault_ids=[vault_id],  # MCP OAuth credential
    resources=[{
        "type": "github_repository",
        "url": "https://github.com/owner/repo",
        "authorization_token": os.environ["GITHUB_TOKEN"],  # git access
    }],
)
```